# Case Study: Captioning a Furniture Catalog Overnight with Claude Opus 4.5

A furniture retailer wrote product descriptions from photographs through the Claude API. The job suited Claude Opus 4.5's input and output types: text and images go in, and text comes out. Each request carried a photo plus written instructions. The configuration named the alias `claude-opus-4-5`; the dated model ID `claude-opus-4-5-20251101` would also have been valid on the Claude API.

**The cost decision.** Nobody needed the captions immediately, so the team used the Batch API, which halves both input and output prices. A run with 20 million input tokens and 2 million output tokens costs $100 plus $50 at the base rates of $5 and $25 per million tokens (MTok). Batched, it costs $75. The team also priced prompt caching for its daytime tool: reads at $0.50 / MTok, but writes above the base input rate, at $6.25 / MTok for the 5-minute cache and $10 / MTok for the 1-hour cache.

**The idea that failed review.** An engineer proposed generating a whole printed catalog in one batched response with the `output-300k-2026-03-24` beta header. On the Message Batches API, that header allows up to 300k output tokens for Claude Opus 5.5, Opus 5, Opus 4.8, Opus 4.7, Opus 4.6, Sonnet 5.5, Sonnet 5, Sonnet 4.6 and Haiku 5.5. Claude Opus 4.5 is absent from that list, and its stated max output is 64K tokens on the synchronous Messages API. The team kept one request per product.

**The open item.** Claude Opus 4.5 is deprecated and retires on January 22, 2027, so the pipeline needs a different model before that date.